**`AssistantMessage` usage fields in the Python Claude Agent SDK**

`AssistantMessage` is the dataclass that represents an assistant message in the Python Claude Agent SDK. It exposes per-step data directly: `message.usage` holds the token counts and `message.message_id` holds the ID. A step is one request/response cycle within a `query()` call.

```python
# message is an AssistantMessage
usage = message.usage
step_id = message.message_id
```

The TypeScript SDK provides the same data but nests it, as `message.message.usage` and `message.message.id`.